**What does a blocked connector look like to the member?**

*I restricted connectors by role on Claude Enterprise. How do I confirm from a member's account that the blocks are working?*

Look in three places. In the connector menu, blocked connectors don't appear at all, while any connector with at least one granted tool does. In connector settings, individual blocked tools are grayed out with the message "This tool is not enabled for your role. Contact your administrator." In a conversation, have the member ask Claude to use a blocked tool; Claude reports that it has no tool for the task. A connector that is still visible in the menu therefore isn't a sign of failure if the member's role grants one or more of its tools.